Keeping a server address out of source code is possible when the Anthropic Python SDK has to send its Claude API requests somewhere other than the usual endpoint. Rather than writing `Anthropic(base_url="http://my.test.server.example.com:8083")`, a developer can supply the address through the process environment and construct the client without that argument. The environment variable that serves as the alternative to `base_url` is named `ANTHROPIC_BASE_URL`.